Keyword research, YouTube search, outliers, trending videos and trend categories each appear in the name of a tool offered to Claude by one marketplace connector. The exact identifiers are `vidiq_keyword_research`, `vidiq_youtube_search`, `vidiq_outliers`, `vidiq_trending_videos` and `vidiq_trend_categories`. Their shared `vidiq_` prefix, which all of the connector's listed tools carry, matches the connector's name in the Claude marketplace: vidIQ.